**Why does `haiku` give me Haiku 4.5 in Claude Code?**

*My teammate gets Haiku 5.5 from the same alias. I'm on Bedrock, if that matters.*

It does matter, because the `haiku` alias in Claude Code resolves differently by provider. The Anthropic API gives Haiku 5.5. You get Haiku 4.5 on Amazon Bedrock, and also on Claude Platform on AWS, Claude Models on Google Cloud (Anthropic managed), Google Cloud's Agent Platform and Microsoft Foundry.

Claude apps gateway follows its own rule. The alias gives Haiku 4.5 when the gateway offers that model. When it doesn't, Claude Code v2.1.354 or later uses the newest Haiku available from the gateway.